Two decisions shape what your observability platform gets from a Claude API OpenTelemetry destination. One is scope, meaning which workspaces have their spans delivered; you answer with **All**, **Selected**, or **All except** in the Claude Console's **Workspaces** setting. The other is the content mode of the spans, either **Metadata only** or **Full content**. You pick that mode in the **Traces** section, using the setting called **Span content**.